Writing guidance for one Slack channel leaves the guidance set above it in place. Suppose an organization has a convention written for all of Slack, a workspace has its own note, and a channel states where to file its tickets. Claude reads all three in that channel, joined from widest to narrowest: **Slack**, then workspace, then channel. This concatenation is how Claude Tag combines per-scope custom instructions, where a scope is the level at which the text was written.